**Q: People say an "AI-first culture" makes a company faster, but that sounds vague to me. What did it look like in practice at Zapier?**

Anthropic's Claude Enterprise case study offers a small, concrete example. Instead of scheduling a follow-up for next week, teams at Zapier now suggest meeting later the same day. The case study attributes this to the company's cultural shift toward AI, which it says enabled teams to move faster and work more strategically.

Zapier CEO Wade Foster explained why such changes matter: "Those little gains compound. They build speed, energy, and trust." The shift included a March 2023 "Code Red," when Zapier paused normal business operations for a company-wide AI hackathon.